# Three kinds of evidence about a legacy build

The `modernize-preflight` command of the code-modernization plugin has Claude learn how a legacy system builds from a person, from files and from a trial.

**The person (Check 0).** Two of the five questions put to the user concern the build: whether this environment can restore, build and run the tests (and roughly how long full CI takes), and whether bespoke machinery exists, such as an internal package feed, a code generator or a build wrapper. The other three cover scope, prior modernization attempts and anything off limits. The command asks because the costliest mistakes are things someone who knows the system answers in seconds. Replies go verbatim, caveats intact, into the **Answers** section of `PREFLIGHT.md`. All five questions always appear there, and an unanswered one carries the words "an open item the human must fill in".

**The files (Check 3a).** Claude reads the CI or pipeline definition (`azure-pipelines.yml`, `Jenkinsfile`, `.github/workflows/`, `.gitlab-ci.yml`, build JCL procs, a `Makefile`) and the build configuration above or beside the source (`Directory.Build.props`, `nuget.config`, a parent POM, `settings.xml`, `.mvn/`, a private-registry `.npmrc` or `pip.conf`). The command calls this the most honest record of the pinned toolchain, the real origin of dependencies and the steps a naive build skips. Claude is to quote the pinned version and dependency source and flag bespoke parts.

**The trial (Check 3b).** The smoke test escalates in two levels. Level 1 works for any stack and syntax-compiles one representative file with `cobc -fsyntax-only`, `javac` or `gcc -fsyntax-only`, exposing missing copybooks and includes, dialect flags, and fixed versus free format. Level 2 applies where a build system exists and builds one whole small project as CI would, reaching the private feeds, code generation, shared props and pinned SDKs that one file cannot reveal.